**A cleanup diff with added lines**

Lines added to a tool description can show up in a diff that was meant to slim a Claude API prompt. This happens when the tool was under-described to begin with. Because such a cleanup may grow some text, its effect on latency is timed, not assumed. Diffs of this kind come from `prompt-audit`, the `claude-api` skill's subcommand for instructions, skills and tool descriptions written for older models.